**Q: I've just added the GrowthBook Skills plugin. I figured my very first step is to run the flag creation command. Right?**

Not quite: there is a setup step first. The instructions on the plugin's Claude marketplace listing say to start with `/growthbook:gb-setup`, which configures your GrowthBook API credentials. The plugin's skills connect directly to the GrowthBook REST API. After setup, you can run the other commands, including the one that creates a new feature flag:

```
/growthbook:gb-setup
/growthbook:flag-create
```

The listing also suggests trying `/growthbook:flag-search`, `/growthbook:experiment-design`, `/growthbook:flag-graph` and `/growthbook:flag-cleanup` once the credentials are configured.